**Q: I've seen "up to 2.5x" for Opus 5.5 fast mode, but are there measured agent numbers? I need latency, accuracy and cost.**

The Claude Cookbook's latency eval (November 2, 2026) compared fast mode with standard Opus 5.5 on a claims desk agent at low, medium and high effort. At every effort level, fast mode cut median (p50) and 90th-percentile (p90) latency by 53% to 59%. Accuracy didn't change significantly, and cost per task about doubled. At medium effort, p50 fell from 6.2s to 2.8s, p90 fell from 11.8s to 5.0s, and cost rose from $0.0377 to $0.0766 per task. Latency changes with service conditions, so your results may differ from run to run.